Moving a workload to a new organization or a new cloud account is one occasion on which a quiet Claude integration can begin failing with preserved-thinking 400s. If the application has been altering history ahead of replayed `thinking` blocks, its earlier error-free responses were never a guarantee about later ones. The team has two ways to get ahead of this: stop the history edits that the prefix check detects, or give an explicit value to `prefix_mismatch_behavior`.